**Migration guide: from threshold compaction to on-demand compaction**

Threshold compaction (`compact_20260112`) is configured through the `context_management` field of a Claude Messages API request. On-demand compaction is a separate beta, enabled with the `compact-2026-09-04` header, where your code picks the moment and sends the `compaction` parameter. Work through these steps before switching.

1. **Confirm the model.** On the Claude API, the Messages API offers the beta for Claude Fable 5.2, 5.1 and 5; Claude Mythos 5.2, 5.1, 5 and Mythos Preview; Claude Opus 5.6, 5.5, 5, 4.8, 4.7 and 4.6; Claude Sonnet 5.6, 5.5, 5 and 4.6; and Claude Haiku 5.5.

2. **Check whether you use message threads.** If so, stop here, because on-demand compaction is not available with them. A thread accepts one form of threshold compaction on the Claude API, Claude Platform on AWS and Claude in Microsoft Foundry.

3. **Strip `context_management` from the compaction request.** The two fields can't travel together. This also affects context editing, which uses the same field.

4. **Drop the threshold edit from later requests.** The response gives you a signed `compaction` block that goes first in `messages`. Once a request carries that block, `compact_20260112` can't run on it.

5. **Stop sending the remaining task budget.** If your requests set `output_config.task_budget.remaining`, remove it. It produces a 400 error alongside `compaction`, and again on every request that carries the block.

The field you add to the compaction request is small:

```json
{
  "compaction": {"type": "summarize"}
}
```

Keep the beta header on that request and on each one that includes the block.